Of the two packages a PHP developer installs for the Claude API quickstart, only one carries a version constraint. The Anthropic PHP SDK is requested by name alone, while Guzzle is requested with `^7` appended after a colon. Both go on the same Composer command line, each in double quotes:

```bash
composer require "anthropic-ai/sdk" "guzzlehttp/guzzle:^7"
```

With the packages in place and the code saved in a file called `quickstart.php`, the command that executes it is `php quickstart.php`.